**Someone is leaving our team on Friday. If the Claude Desktop, Claude Code, and Claude for Microsoft 365 switches are all off for them in Claude for Government, they're locked out, right?**

Don't rely on that. Those three switches on the Claude for Government **Config** page in the admin portal turn off applications. They don't turn off accounts, and they are not a security boundary. Their purpose is to control which applications the affected members can use.

To cut one member off from everything at once, deactivate that member's account.